**Q: I'm new to this. In the Zoom plugin's AI Integration setup, how does meeting content actually get from Zoom to my AI model?**

It passes through three stages. The AI Integration guide in the Zoom plugin, part of the partner-built folder in Anthropic's knowledge-work-plugins repository, starts its architecture with the Zoom meeting. The meeting feeds a middle layer, which is either RTMS (the route the guide uses for real-time media access) or a bot SDK. That middle layer supplies the audio, video and transcript. The data then moves on to the AI/ML pipeline, the final stage.

In short, the order is Zoom meeting, then RTMS or bot SDK, then AI/ML pipeline. Your model sits in the last stage and receives meeting content through the middle one.